Caffeine's listing in the Claude marketplace makes two resilience claims about the apps it deploys onto the Internet Computer (ICP). First, unlike on a normal cloud account, the apps "can't be taken down or shut off." Second, they are "built to be immune to infrastructure hacks and traditional cyber attacks." Both statements are Caffeine's own claims about its AI app builder and the infrastructure it uses.